**Q: What kinds of writing would I actually review with the document-critique playground?**

The document-critique template, which belongs to the playground plugin in Anthropic's claude-plugins-official repository and sets up an approve/reject/comment review of a text, lists five example use cases:

- **SKILL.md review** looks at skill definition quality, completeness and clarity.
- **README critique** covers documentation quality, missing sections and unclear explanations.
- **Spec review** checks requirements clarity, missing edge cases and ambiguity.
- **Proposal feedback** addresses structure, argumentation and missing context.
- **Code comment review** examines docstring quality and inline comment usefulness.

These are examples, and the template also applies to any text that needs structured feedback through that workflow.